Most of the process of building an eval for a Claude app can bend to suit the user. Two moments cannot be skipped: agreeing on which examples the app will be tested with, and agreeing on how its outputs will be graded. Work stops at each until the user clearly says yes to a stated proposal. The `claude-api` skill's `/claude-api build-eval` workflow calls these moments sign-offs and always requires both.